**Pairing session: a wrapper that reports whether the fallback answered**

Two engineers are writing a Python helper around `claude-fable-5-2` on the Claude API, using the beta server-side refusal fallback, which re-runs a declined request on a second model in the same call.

```python
def ask(client, prompt: str):
    response = client.beta.messages.create(
        model="claude-fable-5-2",
        max_tokens=16000,
        betas=["server-side-fallback-2026-07-01"],
        fallbacks=[{"model": "claude-opus-4-8"}],
        messages=[{"role": "user", "content": prompt}],
    )
    fallback_ran = any(
        entry.type == "fallback_message" for entry in response.usage.iterations or []
    )
    rescued = fallback_ran and response.stop_reason != "refusal"
    return response, rescued
```

**Ines:** Why look in `usage.iterations`? The content has `fallback` blocks that mark each switch.

**Tomas:** Sticky turns don't carry one. On those turns the fallback model serves through sticky routing, and the `fallback_message` entry is the signal that covers them.

**Ines:** And the comparison with `"refusal"`?

**Tomas:** The fallback model, here `claude-opus-4-8`, can refuse too. We say "rescued" only if it ran and the final stop reason isn't a refusal. In that case `response.model` names the model that served the reply.

**Ines:** Finance will want that name.

**Tomas:** They will, because the rescue bills at the fallback model's own rates. A mid-stream decline is charged at normal rates as well. Cache repricing is automatic, so we add no logic for it.

**Ines:** Could the nightly batch job share these parameters?

**Tomas:** No, the Batches API rejects `fallbacks`. It's also unavailable on Amazon Bedrock, Vertex AI and Microsoft Foundry, and it isn't listed for Claude Platform on AWS. On those platforms we would register the client-side `BetaRefusalFallbackMiddleware` on the client.